On a Monday morning, a retirement planner wants to see which client appointments are ahead, look back at those already held, and reread what was said in one of them. She asks a colleague whether Claude has any way to reach that material.

Her colleague points to Zocks, a plugin in the Claude marketplace that connects Claude to financial advisors' client data, including meeting insights. Zocks lists three meeting tools:

```
meetings_list_past_sessions
meetings_list_upcoming_sessions
meetings_get_transcript
```

The names line up with her three wishes. `meetings_list_upcoming_sessions` refers to sessions still to come, `meetings_list_past_sessions` to sessions that have already happened, and `meetings_get_transcript` to getting a transcript. These three are the only tools on the Zocks listing with the `meetings` prefix, out of eight tools in all.